**Q: With the anthropics/healthcare fraud-detection skill, I export `FRAUD_OUT_DIR` once and every later command picks it up, yes?**

No. Every script in the skill honors `FRAUD_OUT_DIR`, but the variable does not persist across separate Bash calls. It has to be re-exported, to the same absolute path, at the top of each shell block that needs it.

The variable points to the run directory. Each invocation gets its own minute-stamped one, which preserves prior runs side by side:

```bash
export FRAUD_OUT_DIR="$CLAUDE_HEALTHCARE_DATA/fraud-detection/out/run-$(date +%Y%m%d-%H%M)"
mkdir -p "$FRAUD_OUT_DIR"
echo "$FRAUD_OUT_DIR"
```

In later blocks, set it to the path that `echo` printed.